**Our firewall blocks most outbound traffic from the sandbox container, yet the agent still fetched a public page. We run Claude Managed Agents with a self-hosted environment. How did that get through?**

The request never started in your container. In Managed Agents, `web_search` and `web_fetch` execute on Anthropic's servers for both `cloud` and `self_hosted` environments, so egress rules around your sandbox don't apply to them. Your firewall covers what bash and code do inside the container.

Control the two web tools in the agent toolset, which is the agent's configuration of built-in tools. Either turn them off, or narrow where they can go using `allowed_domains` or `blocked_domains`.